Printing a heading when Claude begins a text block, writing out the words as they come, and adding a divider when the block ends takes three Claude API stream events. A new block, whether text or `tool_use`, is signaled by `content_block_start`. Every token or chunk of incremental content arrives in a `content_block_delta`. Completion of the block is reported by `content_block_stop`. The example uses the Python SDK.

```python
with client.messages.stream(
    model="claude-opus-5-6",
    max_tokens=64000,
    messages=[{"role": "user", "content": "Compare tea and coffee"}]
) as stream:
    for event in stream:
        if event.type == "content_block_start" and event.content_block.type == "text":
            print("[Response:]")
        elif event.type == "content_block_delta" and event.delta.type == "text_delta":
            print(event.delta.text, end="", flush=True)
        elif event.type == "content_block_stop":
            print("\n---")
```